An engineer at a security firm is building a tool that triages vulnerability reports. She has seen the model ID `claude-mythos-5-2` and wonders whether she can paste it into her configuration the way she would any other model name.

That depends on her organization. Claude Mythos 5.2 is available only to organizations verified through one of Anthropic's verification programs, of which the Cyber Verification Program is one example. There are two routes to request access: apply to the verification program that covers the use case, or contact the organization's Anthropic account team.

In the meantime she can build on Claude Fable 5.2 (`claude-fable-5-2`), which requires no access approval on the Claude API. Claude Mythos 5.2 has the same capabilities as Claude Fable 5.2, and requests to both models follow the same rules for thinking, effort, prefill, and tool choice.